**One read scope for three custom field endpoints**

Three Zoom Contact Center endpoints share a single granular OAuth scope in the Zoom plugin's reference: "Get an address book's custom field", "List an address book's custom fields" and "List a contact's custom fields". No dedicated list scope is given for custom fields, so all three map to `contact_center:read:address_book_custom_field:admin`. Adding, changing or removing a custom field swaps the action to `write`, `update` or `delete` on the same `address_book_custom_field` resource.